**What is the Facebook Ads Optimizer plugin in the Claude marketplace, and does it change my campaigns?**

Facebook Ads Optimizer - Automations.app is a plugin listed in the Claude marketplace. Its listing describes four jobs: auditing Facebook and Instagram ads, checking Meta Pixel and the Conversions API, drafting ad creative, and planning Meta Ads improvements. That planning is described as read-only, and several of its skills are explicitly limited to review, with no campaign or budget changes. The plugin includes 10 skills, all of them instruction-only. Among them are `facebook-ads-account-audit`, `facebook-ads-action-plan`, `facebook-ads-audience-placements`, `facebook-ads-budget-bidding`, `facebook-ads-conversion-qa` and `facebook-ads-creative-copy`.